For a status page listing his company's Claude Workspaces, front-end developer Rafael wants a colored badge, small labels like environment and team, and dates on each card. He needs to know what format those values arrive in before building the component.

The Claude API's Get Workspace endpoint (`GET /v1/organizations/workspaces/{workspace_id}`) supplies them, and its example response shows the formats. `tags` is an object of string keys and string values, `display_color` is a hex color, and `created_at` and `archived_at` are timestamps:

```json
{
  "archived_at": "2024-11-01T23:59:27.427722Z",
  "created_at": "2024-10-30T23:58:27.427722Z",
  "display_color": "#6C5BB9",
  "tags": {
    "env": "prod",
    "team": "platform"
  }
}
```

From this excerpt Rafael plans to use `display_color` for the badge, render each `tags` pair as a label, and parse both timestamps as dates.